# What a Claude plugin is and where it works

A plugin is a package that customizes how Claude works for a role, a team, and a company. One plugin bundles skills, connectors, and sub-agents, so the person who adds it has a ready-to-go setup from the first conversation and does not configure each piece separately. Plugins are available on all Claude plans.

## The library

Claude includes a growing library of plugins for common knowledge work. It covers sales, finance, legal, marketing, HR, engineering, design, operations, data analysis, and more, and each plugin comes pre-configured with the skills and connectors relevant to its function. The full collection of Anthropic-built plugins is on GitHub. Partners build some plugins too: Salesforce in Claude and Intuit QuickBooks in Claude each bundle the partner's own connectors and skills.

## One account, several places

Plugins can be added and used in chat on the web, in the Chat tab of Claude Desktop, and in Claude Cowork. A plugin added on the web or in Claude Desktop is saved to the user's account, not to the computer. It therefore follows the user to chat, to Cowork, and to Claude Code in the terminal when Claude Code is signed in with the same account.

## Which parts run where

The parts of a plugin do not all run everywhere. Skills and commands work in chat, Cowork, and Claude Code. Hooks and sub-agents run only in Cowork and Claude Code. In chat those two parts appear grayed out, so a workflow that depends on a plugin's sub-agent or hook belongs in Cowork or Claude Code.